**Q: I set `--expected-spawn-seconds` to our average VM boot time. Good enough?**

That is too low. On the orchestrator for Claude Code self-hosted environments (public beta on Team and Enterprise plans), the value should be at least your p99 time from spawn request to runner registration. Start the clock when the orchestrator receives the request, and count any wait for capacity on your platform in addition to boot time. The flag sets the server-side lease, and the work order, the single-use token a spawned runner registers with, expires together with it. A runner whose workload takes longer than the lease cannot register. If you run several orchestrator replicas, every one of them must use the same value.